An `id` of `sesrsc_011CZkZCKr6eXym1gWMPdQiu`, a `mount_path` of `/workspace/example-repo`, a `type` of `github_repository` and a `checkout` of `{"name": "main", "type": "branch"}` appear together in one sample JSON object, along with `url`, `created_at` and `updated_at`. The token that was sent is absent from it. This object is the example 200 response of the Claude API's Update Session Resource endpoint in the Managed Agents beta.